`./gradlew build` and `./gradlew shadowJar` are the two Gradle commands that correctly build the Kotlin client from the Model Context Protocol (MCP) "Build an MCP client" tutorial. Each creates the shadow JAR, meaning the JAR packaged with all dependencies. `./gradlew jar` should not be used for this. If the build reports JDK version errors, the installed JDK needs to be version 17 or higher.

```bash
./gradlew build
# or
./gradlew shadowJar
```